**Checking answers, comparing versions, finding errors**

Suppose a developer has two versions of one prompt for a Claude API application and wants to compare them. The same developer may also want to see whether Claude's responses match the answers that were expected, or to go through the outputs looking for mistakes. All three tasks belong to a single practice that measures prompts by automated testing, and that practice is prompt evaluation.